**Letting readers reach the original publication**

Readers of an earnings preview need to click through to the original publication behind a news item, analyst rating or consensus estimate. For that reason, an appendix row built on a Kensho Grounding search result carries the returned address as an `<a href="[URL]" target="_blank">` hyperlink, alongside the excerpt or finding and the search query that produced it. When Kensho's `search` tool gives back no address, the text "Source URL not available" takes its place and the query is kept. The rule is set by earnings-preview-single, a skill in the partner-built S&P Global plugin in anthropics/financial-services, which calls the link the most important part of such a row.